Daily mode of the Legal plugin's `/brief` skill can be placed on a morning scheduled task in Claude Cowork. At the set time it runs by itself, reads the inbox, tracker, and chat, and leaves one short memo covering what's due today, what's new, and what's urgent. An example setup prompt:

```
Set up a scheduled task for every weekday at 8am: read my Gmail, issue tracker, and Slack and run /brief in daily mode to write a memo with what's due today, what's new, and what's urgent.
```